Agents in Claude Managed Agents are versioned, and a session can name the version along with the ID or give the ID alone. In Python, the version-bearing reference is a dictionary of three keys, `type`, `id` and `version`, while the short reference is just the ID. Either value goes into the `agent` argument of the beta method `client.beta.sessions.create`.

```python
# agent and environment already exist
with_version = {"type": "agent", "id": agent.id, "version": agent.version}
id_only = agent.id

session = client.beta.sessions.create(
    agent=with_version,  # or id_only
    environment_id=environment.id,
    async_tools={"type": "enabled"},
)
```